A recipe app's backend began failing right after a teammate added client-level retries for declined requests. The failures appear instantly, and no request leaves the server. Only one endpoint is affected, and it already lists backup models in its request body.

The teammate had registered the Claude SDKs' beta client-side refusal fallback middleware, which holds its own list of fallback entries. The failing endpoint sets the `fallbacks` request parameter. When a request that the middleware handles sets `fallbacks`, the SDK raises an error before anything is sent, which explains why no API traffic shows up.

To fix it, the team removes `fallbacks` from the request and moves those entries to the middleware's fallback list. List entries have the same shape as a `fallbacks` entry, and the middleware tries them in order whenever a response has `stop_reason: "refusal"`.